The destination list of a self-hosted Claude Managed Agents server includes more than model-related services and token endpoints. It covers the server's database, the MCP servers that you allow, the Git hosts that you allow for the repositories that sessions use, and the OAuth authorization servers that you list. Further entries apply only when configured: an OpenTelemetry collector, identity providers for single sign-on, a secret manager or key management service together with the services that issue the server's credential for it, and any other service that you configure the server to call.